Screenwriters upload season-long scripts to a continuity checker hosted on Claude Platform on AWS. Its developer wants the agent to prioritize major plot threads when a job grows long, and he is weighing a Fable model against a Mythos model.

Task budgets give the agent something to prioritize against: an advisory token total for the full agentic loop, set in `output_config.task_budget` on the Messages API. The feature is in beta and requires the `task-budgets-2026-03-13` header.

On his platform the choice is settled by the support list. Claude Platform on AWS lists Claude Fable 5.2, Claude Fable 5.1 and Claude Fable 5 for task budgets and lists no Mythos model. Should he relocate later, the same three Fable models are listed on the Claude API, both Claude Models on Google Cloud offerings and Microsoft Foundry (hosted on Anthropic). They are absent from Microsoft Foundry (hosted on Azure).